Kenji, a release manager, has a long packaging job running through Claude Code in his terminal. Partway through, the job wants him to pick a target region, but he has to check with a colleague first.

The job is an MCP task, meaning a Model Context Protocol (MCP) server runs it itself. A running task can ask for input by opening an elicitation dialog, a prompt through which the server asks the user a question. If `/tasks` is open at the time, Kenji must close it before the dialog shows.

To postpone, he presses `Esc` in the dialog. Once he has the answer, he runs `/tasks`, opens the task's details and presses `Enter` to bring the question back. Answering later needs Claude Code v2.1.324 or later, and it isn't available if he has set Claude to wait for the result.